**The timer behind every MCP tool call in Claude Code**

Three events control how long Claude Code waits on an MCP tool. Claude's call to the tool starts a timer running. A progress update from the tool, meaning a brief report of how much work is done, resets that timer to zero. The timer reaching its limit before the tool finishes makes Claude Code end the call. A tool that reports often enough therefore never lets the timer get that far. The limit is built into Claude Code and is named the idle timeout.